**Worked example: a startup guard for Opus, Sonnet and Haiku agents on Claude Managed Agents**

A team lets each project pick an Opus, Sonnet, or Haiku model for its agent on Claude Managed Agents (beta). This Python guard rejects IDs from outside the supported set for those three families:

```python
OPUS_SONNET_HAIKU = {
    "claude-opus-5-6", "claude-opus-5-5", "claude-opus-5",
    "claude-opus-4-8", "claude-opus-4-7", "claude-opus-4-6",
    "claude-opus-4-5-20251101",
    "claude-sonnet-5-6", "claude-sonnet-5-5", "claude-sonnet-5",
    "claude-sonnet-4-6",
    "claude-haiku-5-5", "claude-haiku-4-5-20251001",
}

def check_model(model_id):
    if model_id not in OPUS_SONNET_HAIKU:
        raise ValueError(f"{model_id} is not in the team's allowed set")
```

The set holds seven Opus IDs, four Sonnet IDs, and two Haiku IDs. Managed Agents supports Fable and Mythos models too; this team has simply left them out.

A guard like this checks configuration before a session starts. It says nothing about how the agent behaved afterward. For a look at what an agent did in one session, the team opens the Claude Console session viewer. Its longer sessions produce too many events for anyone to read, so it adds the optional offline review: a separate job in which Claude reads each session's events once they are written and flags behavior beyond what the agent was granted. The team takes the review prompt, setup steps, and working code from the Claude Cookbook's security review recipe at platform.claude.com/cookbook/managed-agents-cma-agent-security-review.